**Q: I assumed D&B Finance Analytics in Claude only handles one company at a time. Is that true?**

No. The Claude marketplace listing for D&B Finance Analytics includes two uses that look across your whole portfolio. For monitoring portfolio health, the example prompt is "Which customers in my portfolio show elevated risk or signs of deterioration?" For prioritizing risk management work, it is "Which customers should I review first based on recent alerts, exposure, and risk changes?" The first prompt asks which customers are at risk, and the second asks for a review order based on alerts, exposure and changes in risk. Either use requires a D&B Finance Analytics license.